**The ux-copy skill and its approach to interface writing**

UX copy is the text that appears in a product's interface: microcopy, error messages, empty states and calls to action (CTAs). The ux-copy skill in Anthropic's Design plugin has Claude write or review this text for any interface context. It is defined in `design/skills/ux-copy/SKILL.md` in the GitHub repository anthropics/knowledge-work-plugins and is invoked as `/ux-copy <context or copy to review>`.

Five principles govern the writing. Copy should be *clear*, saying exactly what is meant with no jargon and no ambiguity. It should be *concise*, using the fewest words that carry the full meaning, and *consistent*, with the same terms for the same things everywhere. *Useful* copy is copy in which every word helps the user accomplish their goal. The last principle, *human*, asks Claude to "write like a helpful person, not a robot."

Element-level patterns make the principles concrete. A CTA opens with a verb, as in "Start free trial", "Save changes" or "Download report". It is specific, so "Create account" is preferred to "Submit", and its label matches its outcome. Tooltips are to be concise, helpful and never obvious. Loading states set expectations and reduce anxiety. Onboarding text relies on progressive disclosure, which here means presenting one concept at a time.

Tone shifts with the situation. The skill asks for success messages that are celebratory but not over the top and for errors that are empathetic and helpful. Warnings are to be clear and actionable, and neutral messages informative and concise.